**I administer Claude Desktop. I heard Claude Code 2.1.341 hides saved logins from sandboxed commands everywhere, Desktop included. Right?**

Not everywhere. Claude Code 2.1.341 (December 9, 2026) stopped sandboxed commands from reading saved SSH, cloud and similar logins by default, but that hiding was paused in Claude Desktop. The pause had two exceptions: with telemetry off, and on third-party providers where Claude Code's own settings turn on the sandbox.

To keep access, admins were told to set `sandbox.credentials.preset` to `"none"` in managed settings. That came with a warning: without `parentSettingsBehavior: "merge"`, any setting there turns the sandbox off.

A later release let sandboxed commands in Desktop's Code tab read saved SSH and cloud logins again when only `allowedWorkspaceFolders` turns the sandbox on.